"Will we lose three years of curator discussions?" That was the question a museum's exhibitions team put to their developer, who planned to clear out what Claude had stored about the Slack channel for a closed exhibit.

The conversation history is safe. Removing a channel from Claude Tag deletes data on the Claude Tag side, including the channel's settings, its sessions, and its memory, which is what Claude keeps about the channel between sessions. The Slack channel isn't deleted, archived, or changed, and neither is any message in it. The curators can keep reading and posting as before.

The developer can make the removal through the Claude Tag API, which is in beta and available to Claude Enterprise organizations only. The Claude Tag data that gets deleted can't be brought back, because a removal can't be undone.